Short reports from Claude Fable 5 should still be easy to read, since readability matters more than concision. The way to get there is to have the model state what happened or what it found first, follow with the supporting material, and trim by omission:

```text
The way to keep output short is to be selective about what you include (drop details that don't change what the reader would do next), not to compress the writing into fragments, abbreviations, arrow chains like A → B → fails, or jargon.
```

That text belongs to the brevity prompt that begins "Lead with the outcome."